Three table-level operations are named among the data table tools of one Claude marketplace listing: creating a table, listing tables and updating metadata. Creation corresponds to `canvas_data_table_create_data_table`, listing corresponds to `canvas_data_table_list_data_tables`, and the metadata update corresponds to `canvas_data_table_update_metadata`. The listing that contains them is Zoom Canvas, which has separate tools for the columns and rows inside data tables.